# How a Redesigned Claude Code Project Divides the Work

Anthropic released the redesigned version of Claude Code projects in beta on September 17, 2026. Its changelog entry summarizes the division of labor in one line: "Describe what needs to get done and Claude manages the work: it scopes, runs parallel threads, reviews, and assembles."

The user supplies a description of what needs doing. Claude then handles four stages:

1. **Scoping.** Claude scopes the request.
2. **Running threads.** Claude runs parallel threads, meaning several lines of work that proceed at the same time. These threads open pull requests and run the user's tests.
3. **Reviewing.** Claude reviews what the threads send back.
4. **Assembling.** Claude puts the result together.

The threads are linked by a shared project memory. Each thread does two things with it: it adds to the memory, and it draws from it. Every thread in the project takes part in both directions.

Stepping away does not stop a redesigned project. According to Anthropic, the work keeps going after the user leaves, and the user can steer it from a phone. Handing management to Claude therefore leaves the user with two roles described in the announcement: stating the goal at the start, and steering while the work continues.